Before a sprint planning meeting, Aiko needs to break one ticket into tasks. Her team's MCP server should accept hosts that identify themselves with a web address instead of registering, and she wants to know exactly what the server has to do.

That method is CIMD (Client ID Metadata Document), where the host's `client_id` is an HTTPS URL pointing to its metadata. The auth reference of the `build-mcp-server` skill in Anthropic's mcp-server-dev plugin lists four server responsibilities, which become Aiko's four tasks.

First, the server serves OAuth Authorization Server Metadata (RFC 8414) at `/.well-known/oauth-authorization-server` with `client_id_metadata_document_supported: true`. Second, it serves an MCP protected-resource metadata document pointing at that metadata. Third, at authorize time it fetches the `client_id` as an HTTPS URL, validates the returned client metadata and proceeds. Fourth, it validates bearer tokens on incoming `/mcp` requests.